**Avoiding a hard-coded context window in PHP**

An application that works with a configurable model ID can ask the Claude API for that model's context window instead of storing the number in code. Listing all models is unnecessary when the ID is known, because the Claude API PHP SDK can fetch exactly one with `$client->models->retrieve($id)`. The context window is then in the result's `maxInputTokens`.

```php
$id = 'claude-opus-5-6';
$contextWindow = $client->models->retrieve($id)->maxInputTokens;
```